**Q: Our Python service signs Bedrock requests with `AnthropicBedrockMantle`. We're porting it to Go and maybe C#. Is the class called the same thing everywhere?**

Only Python and TypeScript share the name `AnthropicBedrockMantle`. To sign requests to Amazon Bedrock's `bedrock-mantle` endpoint with SigV4, the AWS request-signing scheme, the other Anthropic SDKs each require their own component:

- Go: `bedrock.NewMantleClient()`
- C#: `AnthropicBedrockMantleClient`
- Java: `BedrockMantleBackend`
- PHP: `MantleClient`
- Ruby: `Anthropic::BedrockMantleClient`
- Rust: `bedrock_mantle::Client`

For your C# port, construction looks like this:

```csharp
using Anthropic.Bedrock;

var client = new AnthropicBedrockMantleClient(new() { AwsRegion = "us-east-1" });
```

The standard client with an overridden base URL is no substitute in any of these languages, because that path supports bearer tokens only.